Reading a session's history takes time, and a Claude Managed Agents session can emit events meanwhile. Those events are held for the client when the live stream is already open, because an open stream buffers server-side. A reconnecting client therefore opens the stream, leaves it unread while it walks the history, and consumes it last, deduplicating by event ID. The opening step in the TypeScript SDK is:

```ts
const stream = await client.beta.sessions.events.stream(session.id)
```

History follows through `client.beta.sessions.events.list(session.id)`, and `for await (const event of stream)` finishes the sequence.